The install name `mcp-tunnel-3` belongs only to the new install during the replacement of a Claude Enterprise MCP tunnel marked "This is a beta tunnel". Wherever a step or command for the new install says `mcp-tunnel`, substitute `mcp-tunnel-3`. Give the new install a directory of its own for its files, place it next to the old install, and follow the Helm setup or the Docker Compose setup up to and including the test tool call.